Creating the Amazon S3 bucket and key and granting Anthropic access is a cloud admin's job, done by running a setup file that the Claude Console supplies. Connecting that bucket, attaching a key if one is used, and enabling the feature workspace by workspace falls to an Organization Admin. Safety Cases then go to the organization's reviewers. Together these roles set up and run Enterprise Frontier Safeguards, a beta feature, on Claude Platform on AWS.